**Saying early that confirmation is out of reach**

When measuring funds for a Claude API speed comparison are too thin to confirm results in a fresh pass, that limit is announced before work begins. The outcome then comes as directions and approximate sizes: what is solid, what is only a hint, and the cost of settling each. With more funds, experiments are trimmed first so that one fresh full pass and two rounds of removing each kept change once stay paid for. That protected amount is the final re-run reserve of a measured latency search.